**Q: I'm overriding memory tool settings for a Managed Agents agent on Amazon Bedrock. I figured I could write two entries for `memory_write`, one to enable it and one for its permissions. That works, doesn't it?**

No. `BetaManagedAgentsMemoryToolConfigParams`, the configuration override for a specific memory tool in the Managed Agents API on Amazon Bedrock, allows at most one entry per tool. Put both settings for `memory_write` in a single entry.

The entry's `name` field says which memory tool it configures. Its `type` field is optional, but it must equal `name` if you send it. An entry that includes both looks like this:

```json
{
  "type": "memory_write",
  "name": "memory_write",
  "enabled": true
}
```

Leaving out `type` is also allowed.